A bare `/claude-api latency-optimize`, entered with nothing after it, gives the claude-api skill's latency workflow no permission to edit the project. The same holds when the request is only a question, a request for links or the instruction "change nothing". In these four cases the workflow describes the diff it has in mind for the Claude API application and offers it, leaving the user to approve the edit.